**Q: How stable are Anthropic's published IP addresses, really? And is every request from Anthropic guaranteed to come from them?**

Those questions have different answers. On stability: Anthropic uses fixed IP addresses for inbound connections (your network reaching the Claude API, Claude Console or claude.ai) and outbound connections (Anthropic reaching your systems), and these addresses don't change without notice.

On coverage: no, some traffic uses other addresses. On Claude Platform on AWS and some other clouds and regions, some calls come from unlisted addresses, which can change. OpenTelemetry trace deliveries on Claude Platform on AWS are a specific case of traffic from other addresses. A firewall built only on the fixed outbound ranges, `160.79.104.0/21` and `153.61.208.0/20`, won't match those calls.